**Batch API and standard costs for the Meridian eval**

The Batch API halves the price of input and output tokens. Claude Academy's Meridian example shows the effect on one pass through a 50-case eval, with prices as of August 2026:

| Model | Standard | Batch API |
|---|---|---|
| Claude Haiku 4.5 | $0.0468 | $0.0234 |
| Claude Sonnet 5 | $0.1301 | $0.0650 |
| Claude Opus 5 | $0.3432 | $0.1716 |

Meridian is a fictional consultancy, and each figure covers all 50 of its cases on that single model.